The maintainers of anthropics/claude-cookbooks want to see which cookbooks people run, so they ask that each Managed Agent created in a notebook carry the cookbook's name. Every call to `client.beta.agents.create` should include it as metadata, for example `metadata={"anthropic_cookbook": "claude-cookbooks/data-analyst-agent"}`. A session takes on the tag of its agent, which means the `sessions.create` call stays unchanged. The Claude Cookbooks CONTRIBUTING.md titles this practice "Tag Managed Agents with the cookbook name."